**Keeping a record of packages and allowed hosts**

Before shelving a research environment, Kenji, a lab's scientific programmer, wants to save which libraries it listed and which hosts it could reach. He had planned to reconstruct the list from memory.

The Claude API's beta Archive Environment endpoint, `POST /v1/environments/{environment_id}/archive`, returns the environment as a `BetaEnvironment` object with a `config` field. In the example response, a cloud environment's `config` looks like this:

```json
{
  "networking": {
    "allow_mcp_servers": false,
    "allow_package_managers": true,
    "allowed_hosts": ["api.example.com"],
    "type": "limited"
  },
  "packages": {
    "apt": [],
    "cargo": [],
    "gem": [],
    "go": [],
    "npm": [],
    "pip": ["pandas", "numpy"],
    "type": "packages"
  },
  "type": "cloud"
}
```

The `networking` object has type `"limited"` and holds `allow_mcp_servers`, `allow_package_managers` and `allowed_hosts`. The `packages` object has one list each for `apt`, `cargo`, `gem`, `go`, `npm` and `pip`. Kenji saves this block from the response. The archived environment cannot be used to create new sessions.